A student who wants to come back to an interactive simulation that Claude drew mid-conversation, or to share it with someone else, should ask Claude to turn it into an artifact. The drawing starts out as an inline visual, part of Claude's answer in the chat, and the artifact is the form that can be reopened with its interactivity or passed along. Claude draws inline visuals in its desktop apps and on claude.ai web, for every plan during the beta, but not on mobile yet.